A reader who opens an investigation memo first meets 2-3 paragraphs that cover four things: the allegation put plainly, an overview of scope and methodology, bulleted key findings (Sustained / Not Sustained / Inconclusive) and the actions recommended. That passage is drafted after the rest of the memo and then placed at the front. It is the Executive Summary, as laid out in the memo template of the internal-investigation skill in the employment-legal plugin, which Anthropic keeps in its claude-for-legal GitHub repository.